**"Indicative" in a latency search report**

"Indicative" marks the numbers of a configuration that a measured latency search left at one pass over the eval. The search, which weighs latency changes for a Claude API workload, asks for three full passes only from its chosen results and from the baseline, the current setup. Any other configuration of model, effort and thinking may stay at a single pass, on the condition that its numbers carry this label.